**Style details left to contributors in the Anthropic Ruby SDK**

An intentional `Type === value` check can be rewritten into `is_a?` by autocorrect; the Anthropic Ruby SDK protects it by fencing the line with `rubocop:disable Style/CaseEquality`. Other hand-checked habits include `_1` and `_2` as block params, symbol arrays in brackets, `alias_method`, and parentheses on calls with arguments inside blocks and methods. Strings take double quotes except when they contain double quotes, where single quotes win over escapes, YARD examples included:

```ruby
'{"a": 1}'
```

According to the anthropic-sdk-ruby CLAUDE.md, these are the recurring manual points, and most remaining formatting is decided by Rubocop.